Crunched, an AI Excel analyst built on Claude, error-checks models of any size for linking mistakes, logical flaws and finance-specific methodology errors. Customers use this check as a review layer between analysts and vice presidents (VPs), with Crunched handling the first-pass model review. Anthropic's case study says this saves iteration cycles and gives VPs higher confidence in the work they receive. For one investment banking team, first-pass reviews that typically required VP oversight took minutes.